**The old runners are stopped and the egress rule is on. How do I bring things back and know that sessions work?**

Start replacement Claude Code self-hosted runners from the new unit or pod template. If you use on-demand runners, start the orchestrator again with the address of the self-hosted Agent Proxy (public beta).

Then run one test session of each kind your runners serve, from a Slack channel or from claude.ai/code. Each must be a session that your Claude Tag bundle applies to; bundles allow the hosts that sessions need, with a credential where a host needs a sign-in. For Slack, set the channel's environment beforehand. Include a request that needs a bundle credential, such as a call to an API that needs it, and check that it succeeds.